**Plan requirement for Claude Code projects**

Creating a Claude Code project, a public beta feature in which Claude coordinates parallel threads of work from one conversation, requires a Pro, Max, Ultra, or Team plan, or an Enterprise seat other than **Lite**. On Pro, Max, and Ultra, open claude.ai/code/projects/browse in a browser and look for a **New project** or **New** button. If "Page not found" appears instead, Anthropic might not have turned Projects on for your account.